**I want to add the BM25 flavor of tool search to a Claude Messages API request. What goes in the `tools` array, and does the name need the date on it?**

The date suffix goes on the `type` only, and even there you have a choice: both `tool_search_tool_bm25_20251119` and `tool_search_tool_bm25` are accepted. The `name` must be `tool_search_tool_bm25`. That is the name the model calls the tool by, and it is the one you'll see in `tool_use` blocks. Beyond those two fields, the BM25 tool search tool has four optional ones: `allowed_callers`, `cache_control`, `defer_loading` and `strict`.

```json
{
  "type": "tool_search_tool_bm25_20251119",
  "name": "tool_search_tool_bm25"
}
```